**My phone has a work profile and I use Claude for Android there. Pro plan, US, Android 14, yet no health data appears. Surely it works anywhere once I qualify?**

Qualifying isn't enough in this case, because Health Connect isn't supported when you use work profiles on Android devices. Claude for Android accesses your activity, sleep, vitals and other health data through Health Connect, Android's central health and fitness platform, so the work profile can explain why nothing is showing up. Your plan, location and Android version do match the requirements for this beta feature, which is open to Pro, Max and Ultra users in the US on Android 14 or later.